**Q: Mid-run, my Claude Managed Agents session stopped at a tool call and is just sitting there. Java SDK, toolset on the `auto` permission policy. Bug?**

Probably not. Under the `auto` permission policy (Java SDK 2.63.0 or newer), a tool call can pause and wait for your approval, so check for a paused call first. The reply comes from your own code, in the event loop that streams the session's events.

Which answer you send depends on whether a person is watching. If someone is following the run, that person can approve or refuse the individual call. If nobody is watching, answer `deny`. Do not clear the stall by answering `allow` to every paused call, because a blanket `allow` must never be used.